`display_name` is an optional argument of `anthropic_beta_tunnel`, the MCP tunnel resource in the Anthropic Terraform provider. It is a human-readable name of 1-255 characters, such as `display_name = "Internal MCP servers"`. It cannot be updated in place. Changing it destroys and re-creates the tunnel, and the new tunnel has a new `id`, a new `domain`, a new token and no certificates. By default, `deletion_protection` refuses such a replacement.